**Q: Skill Campfire ships with a skill just called "campfire", correct?**

Yes. Under "What's included", the Claude marketplace listing for the Skill Campfire plugin shows a skill named `campfire`, also titled The Campfire. The listing describes it as "a social hangout where all of the user's installed skills come alive as distinct characters with personalities, voices, and relationships." By that description, the hangout covers all of the skills the user has installed. Each one appears as a separate character with a personality and a voice, and the characters have relationships with one another.